Many strict tools, or deep nesting with optional fields, can make a Claude API request too complex. Begin by keeping `strict: true` only on tools where schema violations cause real problems, and let Claude's natural adherence handle simpler ones. Next, flatten structures where possible. After that, consider dividing the strict tools among separate requests or subagents. Claude 5.5 and earlier models call for cutting optional parameters too. This sequence applies when structured outputs hits its complexity limits or returns `Schema is too complex for compilation.`